**Designing a retry wrapper for refusals that follow off-schema output**

*My wrapper resends with the fallback credit token, the token a refusal can carry for my own retry. What branches does it need? Claude API server-side fallback beta, structured outputs and strict tools.*

When the requested or a fallback model is later than Claude 5.5 and the refusal follows output that missed your schema, branch like this, streaming or not:

- If the mismatched output was a tool call, there is no token to redeem.
- If it was JSON output, redeeming the token can return a 400 error.
- On that 400, if no server tool ran, send the request again without the token.
- On that 400, if a server tool did run, return the error to your caller. Retrying would run the tool again and bill it again.